A lab notebook product serves Claude through Amazon Bedrock to three materials companies, and its onboarding form needs two columns filled in: where each company's retained data lives, and who does the reviewing.

On an Enterprise Frontier Safeguards (EFS) platform, both answers follow from eligibility and from who holds the S3 bucket and KMS key. The vendor makes that choice for each eligible end customer, and the holder also reviews Safety Cases.

The first company is eligible, and the vendor holds the bucket and key: data goes to the vendor's bucket and the vendor reviews Safety Cases. The second is eligible and holds its own bucket and key, so its data is stored there and the review falls to that company. The third is not eligible. Its data is kept in Amazon's storage, and Amazon reviews Safety Cases.